For hands-on coding practice during real work in Claude Code, pick the Learning output style. The task still gets finished, but not all of the code comes from Claude: small pieces are handed to you to write, while Claude takes care of routine implementation. Along the way Claude also explains the choices it makes, using the same `Insight` blocks that appear in the Explanatory style.